`qa_macroeconomic` supplies the macro context for the `/research-equity` command in the partner-built LSEG Financial Analytics Plugin, which sits in Anthropic's financial-services repository. The command calls the tool for three indicators in the company's primary market: GDP, CPI (the consumer price index) and the policy rate. It then summarizes whether the economic environment is a tailwind or a headwind for the company's sector.